Which of the three models behind a language-tutoring app will keep working once Amazon Bedrock starts refusing anything that stores requests? The developer would rather not find out from production errors.

Before setting the retention mode of an AWS account with zero data retention (ZDR) to `none`, check every model you use other than Claude Fable. Send the request under "Check a model's effective mode and allowed modes" in AWS's data retention guide. Only the `bedrock-mantle` endpoint has this request.

- If `allowed_modes` includes `none`, the account can use the model with ZDR.
- If it doesn't, leave the mode alone and contact the Anthropic account team.
- If the model isn't found, it might be offered only on `bedrock-runtime`, and you test it after setting the mode.

An account or project that serves Claude Fable keeps its mode unchanged; contact the account team instead.